# Worked example: an expand button for an MCP App view in Claude

Goal: let the user move an MCP App view (one rendered instance of the app's UI in Claude, on the web or in Claude Desktop) out of the conversation. Add `<button id="expand">` to the view's HTML and use `@modelcontextprotocol/ext-apps` 1.4.0 or later, which `app.addEventListener` needs. The TypeScript script is:

```ts
import { App } from "@modelcontextprotocol/ext-apps";

const app = new App(
  { name: "example-app", version: "1.0.0" },
  { availableDisplayModes: ["inline", "fullscreen"] }
);
const expandButton = document.querySelector<HTMLButtonElement>("#expand")!;

function layOut() {
  const context = app.getHostContext();
  const size = context?.containerDimensions;
  const canExpand = context?.availableDisplayModes?.includes("fullscreen") ?? false;
  expandButton.hidden = !canExpand || context?.displayMode === "fullscreen";
  document.body.classList.toggle("compact", !!size && "width" in size && size.width < 600);
}

app.addEventListener("hostcontextchanged", layOut);
expandButton.addEventListener("click", async () => {
  const { mode } = await app.requestDisplayMode({ mode: "fullscreen" });
  console.log(`Claude set the display mode to ${mode}`);
});

await app.connect();
layOut();
```

**The request.** `requestDisplayMode` sits directly in the click handler, and a key handler works as well. Claude grants the request when there was a recent click or key press in the view, and it opens the view in the side panel. With no such input, Claude refuses.

**The button.** `layOut` hides the button when Claude doesn't offer `fullscreen` or when the view is already in that mode. One comparison handles both large placements, since Claude reports `fullscreen` for the side panel and for full screen, and `inline` for the conversation.

**The layout.** A container narrower than 600 pixels gets the `compact` class. `layOut` runs once after `app.connect()` and again on each `hostcontextchanged` event.

**The result.** A click moves the view to the side panel, hides the button, and logs `Claude set the display mode to fullscreen`. Where the panel can't open, such as in a narrow window or a browser without `Element.moveBefore`, the view goes full screen if Claude offers that mode.